**The scrub predicate for anomalous zeros**

A scrub predicate is the rule that decides which anomalous zero scores are removed from the eval results of a Claude-powered app. An example rule matches attempts that completed with score 0 at a wall-clock time and request count far below the task's normal floor. The predicate is pre-registered, meaning it is decided before the scores exist. Reports then show both the raw score and the scrubbed score.